**Q: My understanding is that Claude Code's auto mode has always sent every shell command through its classifier. Is that right?**

No. Sending every shell command through the auto-mode classifier came as a setting in Claude Code 2.1.193, named `autoMode.classifyAllShell`. It routes all Bash and PowerShell commands through the classifier instead of only those matching arbitrary-code-execution patterns, which is the narrower coverage the setting replaces.

Version 2.1.193 also made auto mode's refusals easier to inspect. It added the reasons for auto-mode denials in three places: the transcript, the denial toast, and the recent denials shown in `/permissions`. When auto mode blocks a command, any of those three will show why.